When Claude Opus 4.7 completes what a prompt asked for and adds nothing extra, a lower effort setting may be the reason. At reduced levels of the effort parameter, which controls token spending, this model keeps its work within the bounds of the request. Developers coming from Claude Opus 4.6 should expect tighter adherence to the `output_config.effort` value they send in the Messages API, particularly `low` or `medium`.